Two workspaces are on the table at a board-game rules chatbot startup: the original one, full of data from the prototype, and an empty one made this morning. The founder wants everything in the chosen workspace to sit under the encryption key her company controls.

The empty one is the better target, provided it retains data. On Claude Platform, a customer-managed encryption key (CMEK) must be attached to a workspace that retains data, and a new workspace is ideal because data already in a workspace stays under Anthropic's key. Attaching to the prototype workspace would leave its existing data under Anthropic's key.

The choice matters before the Admin API attach call is made, since attaching a key can't be undone, and Anthropic can't recover the protected data if the key is deleted. Claude Enterprise, Claude Platform on AWS, and Claude Models on Google Cloud (Anthropic managed) have separate CMEK setup steps.